# The shape of a messages usage report

The Messages Usage API, part of Anthropic's Admin API, describes Claude API consumption in three layers. A call to `usage_report/messages`, authenticated with an Admin API key, returns an object whose `data` field is a list of time buckets. A bucket is one slice of the requested period: it records when the slice begins in `starting_at` and lists its usage in `results`. For daily reports, `bucket["starting_at"][:10]` gives the date.

Three token counts sit directly on each result. `uncached_input_tokens` counts uncached input, `output_tokens` counts output, and `cache_read_input_tokens` counts cache reads.

Two other measures lie one level deeper. Cache creation is an object named `cache_creation` with two fields, `ephemeral_1h_input_tokens` and `ephemeral_5m_input_tokens`, and the total of cache creation tokens is their sum. Web searches are counted under server tool use, at `server_tool_use.web_search_requests`.

This Python function flattens one result, defaulting missing values to zero:

```python
def flatten(result):
    cache_creation = result.get("cache_creation", {})
    return {
        "uncached": result.get("uncached_input_tokens", 0),
        "output": result.get("output_tokens", 0),
        "cache_reads": result.get("cache_read_input_tokens", 0),
        "cache_creation": cache_creation.get("ephemeral_1h_input_tokens", 0)
        + cache_creation.get("ephemeral_5m_input_tokens", 0),
        "web_searches": result.get("server_tool_use", {}).get(
            "web_search_requests", 0
        ),
    }
```

The `{}` defaults on the nested lookups keep the second `.get` call working when the outer object is absent. Web search requests are a count of searches, so they belong in their own column rather than in a token total.